A language-learning app needs an agent to prepare new practice sentences at 8 PM each day for a team in Los Angeles. A colleague also asks whether a second job could run every 20 seconds.

In Claude Managed Agents (beta), a scheduled deployment gets its timing from the `schedule` object. It has `"type": "cron"`, a cron `expression`, and a `timezone`. The C# and Go SDKs name these `Schedule`, `Expression`, and `Timezone`. In the Python SDK, the daily job passes this argument to `client.beta.deployments.create`:

```python
schedule={
    "type": "cron",
    "expression": "0 20 * * *",
    "timezone": "America/Los_Angeles",
},
```

The expression is standard POSIX cron, ordered `minute hour day-of-month month day-of-week`, and the timezone is an IANA identifier. The 20-second idea cannot be expressed, because the finest granularity supported is the minute level.